Scanning only the failed items, a PHP developer at a hotel-guide company never finds the half-finished city guides that editors complain about. Every result from the bulk job is marked as a success.

He is looking in the wrong place. In a Claude API Message Batch with Resumable Messages enabled (beta header `resumption-2026-10-08`, here on `claude-sonnet-5-6`), a paused request shows up as a `succeeded` result. The sign of a pause is in the message's `stop_details`:

```json
"stop_details": {
  "resumption": { "type": "available", "token": "Er0BCkYIBxgC..." }
}
```

If `resumption` is present and its `type` is `available`, the request paused, and `token` holds the resumption token to send in a new batch. In the PHP and Java SDKs the outer field is `stopDetails`. The C# and Go SDKs use `StopDetails`, `Resumption` and `Token`.